Sofia saved a new function on her MCP server a minute ago, switched to her open Claude Code window, typed `@`, and saw no sign of the document she had just made attachable. She rereads her code twice looking for a typo.

The function is an MCP resource, data that a server offers for attaching to messages, and what's missing is one step after writing it. Her MCP server runs on her own computer, and Claude Code launches a local server with each session. She needs to start a new Claude Code session so the server starts with the new function. Had the server been running somewhere else, she would deploy the new code instead. After either step, typing `@` shows the server's resources next to her files, ready to pick.